Ravi builds internal tools at a consultancy, and he is tired of colleagues asking about the approval dialog in Claude Desktop. His workaround was to make the bootstrap server, the HTTPS endpoint that returns each user's configuration, declare itself trusted in its own response. The dialog still appears.

He has the right key in the wrong place. `trustBootstrapDelivery` overrides the default consent behavior in either direction: it can remove the prompt where it would be shown by default, or bring it back where delivered values would be trusted by default. Claude Desktop accepts the key only from device management or from the local configuration file. It never accepts it from the bootstrap response, because the key tells the app whether to trust that server.

Ravi should drop the key from his response and set it on the device, in whichever of those two places holds the device's configuration.